`ant__...` custom tool names have to be cleared in the same `agents.update()` that turns dynamic workflows on for a Claude Managed Agents (beta) agent. An agent that has such a tool accepts only an update that sends `tools` with no `ant__` name in it. A tool called `ant__search`, for example, is either renamed to something like `search` or removed, and the resulting `tools` go into the request alongside the `multiagent` change.